**`AWS_BEARER_TOKEN_BEDROCK`, `awsAuthRefresh` and `awsCredentialExport` in Claude Code**

`AWS_BEARER_TOKEN_BEDROCK` is the environment variable through which Claude Code 1.0.51 (July 11, 2025) added support for Bedrock API keys. `awsAuthRefresh` and `awsCredentialExport` are helper script settings for AWS token refresh, both added in version 1.0.53 on July 18, 2025. `awsAuthRefresh` was for foreground operations like `aws sso login`, while `awsCredentialExport` was for background operation with an STS-like response.